A public library's catalog helper has a system prompt paragraph listing which web actions Claude may use. Its developer would rather set this in the request and wants to know which settings exist.

The browser use tool is declared as one entry of type `browser_toolset_20260801`, with no `name`, in the `tools` array of a Messages API request (the helper uses `claude-haiku-5-5`). Besides `type`, that entry accepts three fields: `configs`, `cache_control` and `allowed_callers`.

`configs` is the one for per-action control. It's an object keyed by member name, a member being one individual tool such as `hover` or `navigate`. Each member's value accepts two fields: `enabled`, which sets whether Claude is offered the member, and `defer_loading`, which sets whether the toolset's definition is deferred for tool search.

```json
{
  "type": "browser_toolset_20260801",
  "configs": {
    "middle_click": { "enabled": false }
  }
}
```

The application must still answer a call to a disabled member with an error result.